**I have sessions in progress. If I change my agent's `multiagent` type now, will they switch behavior halfway through?**

They won't. In Claude Managed Agents (beta), using `agents.update()` to change the `multiagent` type, for example from the older `coordinator` type to `multiagent_20261001`, leaves existing sessions alone. Each of them keeps the old `multiagent` block. A session that began under `coordinator` therefore goes on delegating only to the agents that block listed, and it still can't start workflow runs, even though the updated agent has workflows enabled. This also matters when you verify the migration: an old session won't show the new configuration, so create a new session with `sessions.create()` to try it out.